Changing an existing Claude Managed Agents (beta) environment uses `POST`, the same HTTP method as creating one; the path tells them apart. A `POST` to `/v1/environments/{environment_id}` is UpdateEnvironment, while a `POST` to `/v1/environments` is CreateEnvironment. Reads follow the same split. Details for a single environment come from `GET /v1/environments/{environment_id}` (GetEnvironment), and the list comes from `GET /v1/environments` (ListEnvironments). Python and TypeScript name these `update`, `create`, `retrieve` and `list` under `client.beta.environments`.